**Helping a teacher accept every correct answer**

A math anchor task sometimes has several correct responses or equations. So that the teacher accepts all of them, the lesson plan has to say so outright whenever that is the case. The place for that statement is one of the three or more Explore-phase notes that name a student response, its significance and the teacher's next action. The `k12-lesson-plan-creation` skill in Anthropic's k12-teacher-skills repository calls these notes look-fors.